The worked P&L (profit-and-loss) example in the month-end-prep skill of Anthropic's Small Business plugin begins with key figures set against the prior month. These are revenue, COGS (cost of goods sold) with the gross margin that results, and net income. Revenue and net income also carry month-over-month percentage changes. A short list of drivers accompanies the numbers. The example then turns this material into a plain-language narrative that addresses the business owner directly, with phrases such as "your best month yet".